**Step-by-step checklists in Agent Skills are only for running scripts, right? My Skill just summarizes research papers and has no code.**

Code isn't required. The checklist pattern, in which Claude copies a list of steps into its response and checks them off, works for any complex, multistep process, analysis tasks included. A research synthesis workflow can use five steps:

1. Read all source documents, noting the main arguments and supporting evidence.
2. Identify key themes, including where the documents agree or disagree.
3. Cross-reference claims, recording which document supports each point.
4. Create a structured summary organized by theme.
5. Verify citations, confirming that every claim references the correct document.

None of these steps runs a script, and the checklist still helps you and Claude track progress through the work.